A media company lets Claude in Slack reach its systems through `gateway.example.com`. Elise, the administrator, has launched a second service on a sibling subdomain and wants the existing connection to cover both by putting an asterisk in the list of permitted sites.

Claude Tag doesn't allow that for a gateway connection under Federated agent access. The Allowed websites setting on a gateway's connection is exactly the gateway's host, and that is the only host Claude sends the identity token to. The setting can't be widened or given a wildcard.

Elise's existing connection therefore stays at `gateway.example.com`. For Claude to send a token to the sibling host, she would register that host as its own gateway. It would use one of the organization's 5 registered addresses, a limit that counts gateways and authorization-server audience addresses together.